**What the `publish-mcp.yml` workflow does for an npm-based server**

The example GitHub Actions workflow `.github/workflows/publish-mcp.yml`, named "Publish to MCP Registry", releases an npm-based local MCP (Model Context Protocol) server whenever a version tag like `v1.0.0` is pushed. It runs the tests, builds the package, publishes the package to npm, and finally publishes the server to the MCP Registry, which is in preview. These four stages use the following commands, with installation of the `mcp-publisher` tool and registry authentication coming before the last one:

```bash
npm run test --if-present
npm run build --if-present
npm publish
./mcp-publisher publish
```